# What administrators own on a self-hosted Claude Managed Agents console

Several tasks around the console, the browser interface of a self-hosted Claude Managed Agents server, fall to an administrator. This reference groups them by how often they come up.

## Once per setup: sign-in

An administrator sets up console sign-in a single time:

1. Set up single sign-on, with the terminal login included.
2. Serve the console over HTTPS.
3. Add the console's address to the identity provider application.

The third step uses two nearly identical values, both entered in the identity provider for the application registered for the terminal login. For a server at `https://cma.example.com`, they are:

| Setting | Value | Trailing slash |
| --- | --- | --- |
| Second redirect URI | `https://cma.example.com/` | Yes |
| Origin allowed for cross-origin (CORS) requests | `https://cma.example.com` | No |

Someone who only wants to try the console on one machine can use the release's mock sign-in provider instead of these steps.

## As needed: environments and workers

Administrators create the environments that people select when they start sessions. A blank agent's built-in tools, `bash` among them, execute on a worker, and a worker gets its work by polling an environment. A session in an environment with no worker gets as far as its first tool call, which then waits until a worker runs it.

When a developer reports a first tool call that never runs, an administrator can open the environment in the console and look at its **Workers** tab, which shows that environment's workers. Administrators see everything on the server, so they can view the developer's session as well.